# Meeting minutes: EFS on Claude Models on Google Cloud (Google managed)

**Attending:** engineering lead, customer success manager, cloud administrator

**Purpose:** Agree on what is needed to offer Enterprise Frontier Safeguards (EFS) to our end customers, the companies that subscribe to our product, with a promptable offering on Claude Models on Google Cloud (Google managed).

**1. What the requirements cover**
The engineering lead listed three areas: the end customers we can serve, the number of user profiles, and the place their traffic is served from. Whether an offering is promptable or non-promptable decides the first two. It was noted that zero data retention (ZDR) has a different starting point, which is checking which end customers are eligible, and is outside this meeting.

**2. Where traffic runs**
The cloud administrator asked whether an external organization is needed. On Claude Models on Google Cloud (Google managed), end customers are served from a separate project instead. If a non-promptable offering is added later, it can use the same project as the promptable one.

**3. Customers who are not eligible**
The customer success manager reported that two prospects are not eligible for EFS and asked whether to decline them. A promptable offering can provide EFS only to end customers who are eligible when first served, but the others can still use the offering with standard data retention and human review. The two prospects will be offered those terms, and sales material will not describe their service as EFS.

**Actions**
- Cloud administrator: create the separate project for end customers.
- Customer success manager: explain the standard terms to both prospects.